Before approving a new integration on the company's self-hosted GitHub, Fatima, who administers the instance, wants to know what it can change and why. A Claude organization Owner has asked her to look over the app for Claude Code.

The GitHub App manifest generated by Claude Code's guided setup for GitHub Enterprise Server (GHES), available for Team and Enterprise plans, grants read and write access to five permissions:

- **Contents**: cloning repositories and pushing branches
- **Pull requests**: creating PRs and posting review comments
- **Issues**: responding to issue mentions
- **Checks**: posting Code Review check runs
- **Repository hooks**: creating a webhook on a plugin marketplace repository when **Sync automatically** is turned on for that marketplace, on the **Marketplaces** tab or page in claude.ai's **Organization settings**

The manifest's remaining permissions are read-only.